**`allowManagedModsOnly` and an organization's own mods**

`allowManagedModsOnly`, set in Claude Code managed settings, divides installed mods (plugins that run code inside Claude Code) into two groups. A mod that counts as the organization's isn't checked and continues to run. Every other mod counts as a user's and is refused, and that group includes a mod the organization turns on for its members on claude.ai. If none of the mods counts as the organization's, no installed mod runs its hooks.